A teacher wants a talk-only Claude Code session for a classroom demo, with no tools at all, and writes a deny rule of `"*"`. She has heard that the session-ending tool can't be blocked and wonders what will be left.

Normally the EndConversation tool resists deny rules while any other tool remains. Her case is the exception. When deny rules remove every other tool and also match `EndConversation`, as `"*"` does, Claude Code removes EndConversation as well instead of leaving it as the sole tool.

Two variations change the outcome. If an allow rule names `EndConversation` explicitly, it stays despite the `"*"` deny. And if her deny list named every other tool individually without matching `EndConversation`, the tool would also remain.